**Memory versions in Claude Managed Agents**

A memory store in Claude Managed Agents is workspace-scoped persistent memory that survives across sessions, and a memory is one text document inside it. Every mutation of a memory is recorded as a memory version: an immutable snapshot whose ID starts with `memver_`. Versions are what a developer consults to audit the changes made to a store or to roll a memory back.

Each snapshot says what kind of change produced it. The `operation` field takes one of three values: `created`, `modified` or `deleted`.

Two read endpoints expose this history. ListMemoryVersions, at `GET /v1/memory_stores/{memory_store_id}/memory_versions`, returns the store's versions with the most recent first. GetMemoryVersion, at `GET /v1/memory_stores/{memory_store_id}/memory_versions/{version_id}`, returns a single snapshot. Its response has the fields seen in the list and adds the full `content`. The list therefore serves for finding the change of interest, and the single fetch serves for reading what the snapshot holds.

These paths are nested under `/v1/memory_stores/`, and memory store endpoints are in beta with a header of their own. They take `anthropic-beta: agent-memory-2026-07-22` in place of the `managed-agents-2026-04-01` value that agents, environments and sessions use. The SDK sets the memory header on `client.beta.memory_stores.*` calls. A memory store request that carries both headers is rejected with a 400.